When an exhibition closes, a natural history museum's digital team removes its claude.ai project, and their script then asserts that no related session exists. The developer wonders whether that assertion is sound.

It is not. Delete project, part of the Compliance API for Claude Enterprise organizations, removes a project in the new projects experience along with its remote sessions, attachments, and the memory Claude keeps for it. A 200 means the project is gone, but it does not guarantee that every session went with it.

Two groups of sessions can survive. Some of the project's remote sessions can remain. If the project was upgraded from a classic project, sessions dating from before that upgrade can remain as well. The script should record the project as deleted and drop the claim that all its sessions were purged.